**Claude, Anthropic's AI assistant**

Claude is an AI assistant made by Anthropic. It can read documents, draft and edit text, work across the tools a person uses, and reason through hard problems alongside them. People write to it in plain language, and they can attach documents to give it more to go on. When a request might be unclear, the user can ask Claude to put questions to them before it starts. A first prompt does not have to be perfect, because telling Claude that an answer isn't quite right leads it to adjust.